**`AWS_REGION` and the region resolution order**

`AWS_REGION` comes first when Claude Code on Amazon Bedrock determines the AWS region. The full order is:

1. `AWS_REGION`
2. `AWS_DEFAULT_REGION`
3. the `region` on the active AWS profile, read from the shared credentials file first and then the shared config file, which matches AWS SDK precedence
4. `us-east-1`

Claude Code treats a value that isn't shaped like a region name as unset and moves on to the next item. A value containing a slash, dot, or space is an example.